Reading growth that is 70% faster, along with a minimum of 7+ extra weeks of growth in one school year, is the outcome Anthropic's customer case study reports for students using one AI reading product. The case study says multiple independent research studies demonstrate growth far greater than other leading reading technologies produce. The students in question read with Amira, Amira Learning's reading assessment and tutoring technology, which uses Claude for key new features.